### Recovery fails at the first request of the new runner

An agent in Python catches a streaming error, builds a new tool runner from saved messages, and the Claude API rejects the request. One thing to examine is whether a turn that went on to run tools was saved with only the assistant's message. The API refuses a conversation holding such a turn without its tool results. The missing piece is the `tool_result` user turn, which the beta tool runner supplies through `runner.generate_tool_call_response()` at the time the turn is mirrored.